**Organization ID**, shown in the Claude Console at platform.claude.com/settings/organization, is the reference value for judging keys in a Claude Managed Agents (beta) sandbox. Read it for the organization that runs the session, then compare it with the ID of the organization that owns the key. If they differ, another organization owns the key. The exception is an owner on your trusted organizations list, whose credentials you have allowed in your sandboxes. That exception doesn't cover Claude Code routine tokens, which count as another organization's key even when the owner is trusted.